Creating a customer record, updating one, retrieving it, or searching customer information are tasks that a user can bring to Claude with help from a connector in the Claude marketplace. The same connector helps with managing contacts, companies, deals and pipelines. Those capabilities are the ones stated in the listing for Bigin by Zoho CRM, the Zoho Bigin connector.